**Canonical JSON: the checklist**

Canonical JSON, as used in leaves (event entries) of the beta Access Transparency transparency log on the Claude Compliance API, has sorted object keys, no insignificant whitespace, and minimal string escaping. Numbers occur nowhere in a leaf. Optional keys get no special position and are sorted among the required ones. In version `0x02`, an event with `user_profile_id` yields 12 keys, and the JSON ends like this:

```text
"type":"anthropic_access","user_profile_id":"uprof_01H7Z9W1CEpdPaGUP2rbg1XD","workspace_id":"wrkspc_01PaGUP2rbg1XDh7Z9W1CEpd"}
```